**Showing a form or chart in a Claude conversation**

A developer may want people to interact with something visual inside a Claude conversation, such as filling in a form or viewing a chart. In a Claude plugin, that interactive UI is displayed by the MCP connector, the piece that links Claude to the developer's product. The name for it is an MCP App, and a plugin is complete whether or not it includes one.